Something odd happens in a hiking-trail app on iOS 27: its web search results are not displayed the way the developer expected. She wants to compare her code with a project that is known to run, read how the library handles the call, and check whether anyone else has reported it.

All three needs are met in one place. The app uses Claude for Foundation Models, the beta Swift package that makes Claude available in Apple's Foundation Models framework, and its GitHub repository at https://github.com/anthropics/ClaudeForFoundationModels contains the package's code, a runnable example and the issue tracker.

The repository is also where the dependency comes from in `Package.swift`:

```swift
dependencies: [
  .package(url: "https://github.com/anthropics/ClaudeForFoundationModels.git", from: "0.1.0")
]
```

Working with the package requires Xcode 27 (beta) and targets iOS 27, macOS 27, visionOS 27 or watchOS 27, all in beta. Bug reports go to GitHub issues.